**Get User Profile (Claude API, beta)**

Get User Profile is an endpoint of the Claude API, listed among the beta endpoints in the API reference. It uses the GET method on the path below and fetches one user profile by its ID, so that you can check the details stored for it. A user profile is a record of an entity that a platform serves through the API, such as an end-user of its product.

```
GET /v1/user_profiles/{user_profile_id}
```